**Q: Got "Held by Code Review's findings" on my pull request. Can't I just mark the comment threads resolved and move on?**

Only under a condition, and it may not be enough. The standard way to clear this Claude Approvals title is to fix the findings that Code Review posted on the pull request and then push.

Resolving is an option if the `findings` list in the repository's Approvals policy names you. In that case you can resolve the findings' threads. Should the **Claude Approvals** check still be held after you resolve them, push a fix. Be aware too that a failed Code Review from an earlier commit can keep holding the check after your push. If no new review starts, post a new comment containing only `@claude review`, which takes write access.